To save ten minutes, an elevator-maintenance firm's developer plans to skip certificate generation. The proxy in front of his work-order MCP server speaks plain WebSocket, so he reasons that the files would go unused.

They are used one layer down. With MCP tunnels on Claude Platform (research preview), the proxy listens on `:8080` over plain WebSocket, and an inner TLS handshake happens inside that WebSocket stream. The proxy performs it with the certificate and key named in its config:

```yaml
tls:
  cert_file: /data/tls.crt
  key_file: /data/tls.key
```

Anthropic verifies the inner handshake against the CA registered in the Claude Console. The tunnel therefore needs its own CA and a server certificate signed by it. In the manual Docker Compose flow he generates both and registers the CA himself; with programmatic access, the setup component does that work.